A brewery's tasting-notes writer runs on a shared server where another team set the workload identity federation variables. The Python script passes no credential and had always picked up its saved on-disk profile. After the `anthropic` package moves to v2 (Claude API version `2026-10-21`), the profile is passed over.

The lookup order changed. Version 1 used the active profile ahead of the federation variables whenever `ANTHROPIC_CONFIG_DIR` was set or an `active_config` file existed. Version 2 checks the federation variables first and reaches the active profile last.

Setting `ANTHROPIC_PROFILE` to the profile's name keeps it in use, because a profile named that way ranks above the federation variables. It still ranks below `ANTHROPIC_API_KEY` and `ANTHROPIC_AUTH_TOKEN`, so neither of those can be set if the profile is to be chosen.